**Q: I've been representing myself in a civil suit for a while now, so I'm well past the intake stage. My understanding is that Courtroom5 has something for cases already underway. Is that so?**

That understanding is right. The Courtroom5 plugin for Claude includes a tool named `next_step_guidance`, which its Claude marketplace listing describes as "next-step guidance for users mid-litigation." It is the tool meant for people who are in the middle of a case. The listing gives a different role to `case_intake_assessment`, which identifies viable claims and first steps. The third tool, `deadline_calculator`, returns procedural deadlines and the consequences of missing them by state and court level. According to the listing, all three Courtroom5 tools are jurisdiction-aware and cover serious civil matters across all 50 US states.